A customer-support tooling team indexes Cowork conversations for full-text search. An agent searches for a phrase from a long record that Claude pulled from a connected app and gets no hit, although the call to that app is in the index.

The team's data comes from the Compliance API's local session messages endpoint, which serves Claude Enterprise organizations transcripts of sessions run on users' machines. Connector text kept in a file isn't returned with the connector call. In that case, the call's `input` shows only a reference to the file, and a saved result shows only the file's path and a short preview.

The phrase was outside the preview, so that call's record didn't contain it. The indexer can store the path and preview as returned, and the search page should tell users that such connector calls show only an excerpt rather than the full text.